Lena does customer support for a subscription coffee service. Her queue has a customer who needs to be enrolled in the refer-a-friend program, a batch of test entries to clear out, a member to contact, a request from the app team about a mobile login token, and a pending referral to call off.

The GrowSurf plugin for Claude, in the Claude marketplace, lists tools for participants (the people in a program) and for referrals. Enrolling someone maps to `growsurf_add_participant`, and clearing many entries maps to `growsurf_bulk_delete_participants`. Contacting a member maps to `growsurf_email_participant`. The app team's request corresponds to `growsurf_create_mobile_participant_token`, and `growsurf_cancel_delayed_referral` covers cancelling a delayed referral. Managing participants is one of the uses that the listing describes for Claude with this plugin.